Anthropic's Enterprise AI Transformation Guide for Retail holds that scaling AI success depends on developing deep AI capability across every role in a retail organization. Because different audiences need different learning journeys, the guide divides staff into four groups: executive leadership, middle management, frontline teams, and power users and champions. Each group has its own training focus in the guide's Step 3, "Scale impact."